Before a Unity project can use the Zoom Video SDK, each target build needs the microphone and camera permissions specific to its platform. An endpoint on the backend must also exist to supply tokens, and the project has to include the package `ZoomVideoSDK.unitypackage`. These three items make up the prerequisites according to the Unity Video SDK skill, which belongs to the Zoom plugin, a partner-built Claude plugin in the GitHub repository anthropics/knowledge-work-plugins.